The Anthropic SDK for Rust Code of Conduct defines its own scope in two parts. It applies to all project spaces of the anthropics/anthropic-sdk-rust GitHub repository, including issues, pull requests, discussions and any other communication channels associated with the project. Its reach also extends to occasions when an individual is representing the project in public spaces.